An e-learning company runs services in several languages, and each generates long course material with Claude. Nobody wants to write and maintain a continue-after-cutoff loop in every codebase.

The Anthropic SDKs can handle Resumable Messages automatically. This beta feature pauses a long response and finishes it in later requests through a resumption token. Each team passes a helper when it creates the client, along with a limit on the resuming requests of each turn:

| SDK | Helper |
|---|---|
| Python | `BetaAutoResumeMiddleware` |
| TypeScript | `betaAutoResumeMiddleware()` |
| C# | `BetaAutoResumeHandler` |
| Go | `betaresumption.WithResumes()` |
| Java | `BetaAutoResumeInterceptor` |
| Rust | `beta_max_resumes()` |

In Python, for example, a limit of three looks like this:

```python
from anthropic import Anthropic, BetaAutoResumeMiddleware

client = Anthropic(middleware=[BetaAutoResumeMiddleware(max_resumes=3)])
```

The helper acts on requests through the beta messages interface, `client.beta.messages` in Python. The API bills each of the requests it makes.